**Q: Which fields come back in a citation when Claude cites a `search_result` block?**

In the Claude API, such a citation has the type `search_result_location`. It contains `source`, `title` and `cited_text`, plus a few fields that locate the quote in the search results your app sent. A Python example:

```python
{
    "type": "search_result_location",
    "source": "help.example.com/returns",
    "title": "How to return an item",
    "cited_text": "Start a return from the Orders page. Returns are free.",
    # ...plus a few fields that locate the quote in your search results
}
```

`cited_text` is the quote from your document, as opposed to Claude's own wording, which sits in the `text` field of the text block that carries the citation. You get these citations only for search results that have citations enabled.